**`time_bucket_width` and `limit` for former Claude Enterprise report users**

`time_bucket_width` is the Usage and Cost Analytics API (beta) name for what the legacy Claude Enterprise reports call `bucket_width`. It takes the same values but is optional, while `usage_report` and `cost_report` fall back to `1d` when `bucket_width` is absent. `limit` keeps its name and changes its unit: it counts rows instead of time buckets. Cursor rules and the organization-level rate limit carry over unchanged.